The `anthropic_beta_rbac_group` data source, which belongs to the public beta Anthropic Terraform provider, exposes six read-only attributes describing an RBAC (role-based access control) Group:

```
created_at  (String)
id          (String)
name        (String)
role_ids    (List of String)
source_type (String)
updated_at  (String)
```

Five of them are Strings, and `role_ids` is a List of String. These values are read for the group identified by the required `rbac_group_id` argument.